**End-of-project cleanup: what can be deleted and what can only be archived**

A team winding down work on Claude Models on Google Cloud (Anthropic managed) has different options per resource. Deployments and dreams (Dreams is a research preview feature) can be archived, through `deployments.archive` and `dreams.archive`, and no IAM permission exists for deleting them. A memory store allows either choice for a caller with `roles/claude.user` or `roles/claude.admin`. Archiving it is `POST /v1/memory_stores/{memory_store_id}/archive` under `memoryStores.archive`, and deleting it is `DELETE /v1/memory_stores/{memory_store_id}` under `memoryStores.delete`.